Nobody signed off on it, yet a fourteen-hour job started on a makerspace's 3D printer. The client code treats every request from the agent as an instruction and calls the matching function at once.

The missing step is a permission check. In Anthropic's Managed Agents, an `agent.custom_tool_use` event asks the client to run one of its own tools, and the event's `evaluated_permission` field decides whether it may. The client reads that field first. It runs the tool right away only for `"allow"`, after approval for `"ask"`, and never for a denied call, which the server answers itself.

```python
if event.type == "agent.custom_tool_use":
    if event.evaluated_permission == "allow":
        ...  # run, then send user.custom_tool_result
    elif event.evaluated_permission == "ask":
        ...  # send user.tool_confirmation; run only if approved
```

Developers who use the Python SDK's `client.beta.sessions.events.tool_runner` should install the latest SDK, because an older runner can run a denied call.